# Practice exercises: predicting what the Claude API does with a request

Covered Models are Claude models that require 30-day data retention unless an organization qualifies to use them with zero data retention. Legacy ZDR is the legacy zero data retention arrangement.

**1. An organization wants to call Claude Fable 5.1 and Claude Opus 5.6 under Legacy ZDR. Does one rule govern both models?**

No. Claude Fable 5, 5.1 and 5.2 and Claude Mythos 5, 5.1 and 5.2 are unavailable under Legacy ZDR unless Anthropic expressly authorizes them. For Claude Opus 5.6, the organization checks whether it is eligible.

**2. A call to Claude Mythos 5.2 returns a 404 `not_found_error`. Name two possible causes.**

Either the data retention configuration doesn't meet the model's requirement, or the caller has no access to the model. Claude Mythos models report the retention problem as a 404, while other Covered Models use a 400. Ask the account team to confirm access before turning on retention.

**3. Would calling a Covered Model through Amazon Bedrock remove the 30-day requirement?**

It would not, because the requirement applies wherever Covered Models are offered. The location of the data differs: on Amazon Bedrock and Google Cloud's Agent Platform it stays within the cloud provider's environment, with enablement steps in each platform's documentation. On the Claude API and Claude Platform on AWS, Anthropic handles it.

**4. A HIPAA-enabled organization receives a `400` `invalid_request_error` reading "The requested features are not available for HIPAA-configured organizations: code_execution." The team removes that feature and the retry succeeds. Is the request now known to be covered?**

No. The name after the colon identifies what the API refused, and removing it is the right way to retry. A successful response still isn't proof that the Business Associate Agreement covers the features that remain.